**Q: Our MCP connector in the Claude directory shows a nasty error rate for Claude Desktop only, while claude.ai and Claude Code look fine. Did we break something?**

Not necessarily. The Usage by product table in the developer portal (claude.ai/directory/manage) reports a 7-day error rate for each Claude product that called your published remote MCP server. When just one product shows a high rate, the cause may be a client-side issue on Anthropic's end instead of a fault in your server.

That's a possibility, not a guarantee, so it doesn't rule out your server. The error breakdown table can add context, since it lists the top error types and HTTP 4xx and 5xx rates. These metrics are in beta and can trail real traffic by up to 24 hours.